**Which Claude Agent SDK resource fits your situation?**

The Claude Agent SDK lets you embed Claude Code's agent in your own Python or TypeScript application. Several resources support it, and the right one depends on where you stand.

*You have never built anything with the Agent SDK.* Open the Quickstart in the Claude Code docs. By the end you will have built your first agent, whose task is finding and fixing bugs. The Quickstart also describes the API key authentication methods to use. Anthropic does not let third-party developers offer claude.ai login or rate limits in products built on the Agent SDK unless it has approved this beforehand.

*Your project already depends on the Claude Code SDK packages.* You can move that code to the Claude Agent SDK. The Agent SDK docs include a Migration guide written for exactly this change.

*You learn best from complete programs.* Look at the GitHub repository anthropics/claude-agent-sdk-demos, at https://github.com/anthropics/claude-agent-sdk-demos. It holds example agents built with the Agent SDK, published as demo apps for local development.

*You want to see how many agents can be coordinated.* A subagent is a specialized agent spawned for a focused subtask. The Claude Code team orchestrates many subagents at once by using dynamic workflows, and it explains the approach in a blog post on agent harness design at https://claude.com/blog/a-harness-for-every-task-dynamic-workflows-in-claude-code.